Something is off in a saltwater-aquarium advisor built with the Python SDK on `claude-opus-5-6`. Its startup call succeeds and the bill shows a write charge, but a hobbyist's question seconds later is as slow as ever. The developer has compared the two system prompts and found them identical.

One suspect remains outside the prompt text. The startup call is a Claude API prompt cache pre-warm (`max_tokens: 0`), and caching is a prefix match on the rendered prompt. Thinking and effort settings are both rendered into that prompt, so a pre-warm with different values can write an entry that real requests never hit. Compare `thinking` and the `effort` value in `output_config` across the two calls. If real questions send `thinking={"type": "adaptive"}` and `output_config={"effort": "high"}`, the pre-warm should send exactly those. Then check `cache_read_input_tokens` on the first real request. A mismatch is one possible cause; an expired TTL is another.